**Q: I'm on the Free plan and run Linux. Quick write in Claude Desktop is only for paid plans on Mac, right?**

No, it is wider than that on both counts. Quick write, the dictation feature that types your speech into other apps, is part of Claude Desktop for macOS, Windows, and Linux (X11). According to the Claude changelog entry of December 17, 2026, it was rolling out in beta on four plans: Free, Pro, Max, and Ultra. Your plan is therefore on the list. For Linux, the entry names X11 specifically, so check that your desktop session uses X11. Keep in mind that the December 2026 entry described a beta rollout in progress.